A catering marketplace's Python worker restarts, rereads its agent's whole history and shows the operator every menu-quote request twice, along with several that were settled hours ago.

After reconnecting to a Claude Managed Agents session with async tools (beta, header `managed-agents-2026-04-01`), the client narrows the history down by rule. It collects the custom tool calls, which its own code answers, and the calls whose `evaluated_permission` is `ask`. Java and PHP spell that field `evaluatedPermission`, and C# and Go spell it `EvaluatedPermission`. The duplicates appear because the primary thread also lists its subagents' calls, so the worker keeps one entry per call. Next it removes any call with a result on the thread that made it. A built-in or MCP call is also removed when it has a confirmation on that thread.